To let users pick an older Opus, Sonnet, or Haiku version from Claude Code's `/model` picker when it has no built-in row, an administrator can list its model ID in `availableModels`, and a labeled row is added. This works on the Anthropic API, Claude Platform on AWS, Claude apps gateway, and LLM gateways configured with `ANTHROPIC_BASE_URL`. The row stays absent if a `modelPicker` lineup sets `replaceBuiltInOptions`, and releases before v2.1.199 required typing `/model <id>`. The same allowlist keeps excluded models out of the picker.